**400 errors with `project_ids[]`**

*`project_ids[]` on the Compliance API remote session list keeps returning 400. My key spans several orgs and I'm also narrowing by user. What's wrong?*

Probably both of those things. On `GET /v1/compliance/apps/sessions/remote` (Claude Enterprise), the filter for projects in the new projects experience has these rules, and violating any one produces a 400:

- **One organization per request.** With a key that reads several, send the project's `organization_uuid` as the sole `organization_ids[]` value.
- **No `user_ids[]`.** The user filter and the project filter can't be used together, so drop it.
- **A ceiling of 5,000 sessions.** That limit counts the sessions held by all the named projects combined.

If several projects jointly exceed the ceiling, name fewer of them in each request.